**Q: My understanding is that with the Ordinal connector I can stay in the chat with Claude for the whole job, from a rough idea to checking the numbers afterwards. Is that right?**

Yes, that matches what the Ordinal listing in the Claude marketplace says. The connector lets Claude work inside your Ordinal workspace, Ordinal being a LinkedIn-first social media platform for B2B teams. The listing names two stretches of work that happen "without leaving the conversation": going from an idea to a published post, and going from a published post to its results. You could, for example, have Claude capture an idea, draft and schedule it as a LinkedIn post, and later pull that post's performance analytics.